**Q: What is the G2 thing I saw in the Claude marketplace? Is it just a way to search software reviews?**

Reviews are part of it, but not all. The G2 plugin on the Claude marketplace is the G2 MCP server, a connection that lets an AI work with data from the G2 platform. Its listing carries the tagline "Bring real buyer signals into AI workflows," and it describes two kinds of data that the server supplies in real time: Buyer Intent, which covers signals about buyers who are researching in a market, and review insights. Both flow from G2 into AI workflows. The listing includes an "Add to Claude" button.